Net figures from the portfolio analytics platform depend on an advisor-level fee preference, and that basis may not match the net-of-fees performance pulled in Step 1. The Data Note therefore states the preference next to the figures and flags any difference. Altering the setting would be a billing action, not an analysis artifact, so Claude is told never to write it. The guidance belongs to the portfolio-rebalance-review skill in Claude for Financial Advisors, a plugin published by Anthropic.